"Join failed" appears twice in the troubleshooting table of the Zoom plugin's SDK logs reference (Anthropic's knowledge-work-plugins repository), once for each possible cause. The first is an invalid signature, and the fix is to check how the JWT is generated: its exp (expiry) should be about 10 seconds after its iat (issued-at time), though iat can be up to 2 hours in the past. The second is a meeting that is not found, which calls for verifying the meeting number and confirming that the meeting hasn't ended.